**Q: Am I right that before starting with Agent Skills I should decide which Claude product I'm building on?**

That matches Anthropic's suggested first step. To get started with Agent Skills, which are folders of instructions, scripts and resources that agents load on demand, Anthropic says to pick the surface you build on: claude.ai, the Claude API, or Claude Code. The choice has a practical effect, since installation differs among the three. A skill is uploaded to claude.ai as a zip, uploaded to the Claude API through the Skills API, and added to Claude Code by placing its folder in `~/.claude/skills/` (personal) or `.claude/skills/` (project).